Summarizing a call after it ends, adding detail to a ticket, making a library of clips searchable, and writing notes for internal review or a handoff can all start from a single file transcribed on request. The Zoom plugin for Claude, a partner-built plugin in the anthropics/knowledge-work-plugins repository, lists these in its `scribe` skill as the common downstream uses of on-demand transcription, the scenario that relies on Zoom Scribe fast mode.